**Visible names in folders that were never listed**

While reviewing an agent's log, a security analyst sees that a sandboxed command printed the file names inside an application's folder under `AppData\Local`. That folder is not on any list of readable directories, and she wants to know whether something leaked.

This is documented behavior of the profile read grant in the Anthropic Sandbox Runtime (srt) Windows alpha, the feature that lets sandboxed commands read selected parts of a user's profile. Every child of `%LOCALAPPDATA%` and of `%LOCALAPPDATA%\Microsoft` is treated as a container, even when unlisted. An application may keep an embedded browser profile there, which is an exclusion, and the directory has to be a container so that the exclusion's deny can be reached.

As a result, sandboxed commands can list the names of the files and folders directly inside such a directory. They cannot read them.